Managed Agents prompt caching is a Beta offering that covers all models and is listed on three platforms: the Claude API, Claude Platform on AWS, and Claude Models on Google Cloud (Anthropic managed). Prompt caching is the feature that lets Claude requests resume from a previously processed prefix. Four other platforms list only the Messages API for it: Amazon Bedrock, Amazon Bedrock (bedrock-runtime), Claude Models on Google Cloud (Google managed), and Microsoft Foundry.